# Worked example: one session on Claude Code 2.1.246

Suppose a developer is running Claude Code 2.1.246, which includes the changes from 2.1.243, and moves from one project to another during a session.

She begins by running `/cd` to reach the second project. Its project settings, hooks, skills and agents apply right after the move, with no `--resume` needed. The project has an `.mcp.json` file, and its servers also take effect now, behind the usual approval prompt. This behavior arrived in 2.1.246.

Next, a sandboxed Bash command needs a network host that has not been allowed yet. Because 2.1.243 removed the list of allowed hosts from the sandboxed Bash tool prompt, Claude attempts the request instead of assuming the host is blocked, and she can approve it.

Part of the work goes to a subagent, an agent working on a delegated task, and it runs into its `maxTurns` limit. The result is marked as partial and carries a hint to continue the subagent via `SendMessage`. On versions before 2.1.246 it would have appeared finished.

Finally, she has a script that posts to the cross-session messaging inbox socket. The script opens its connection first and then spends a minute preparing its data. Since 2.1.243 the socket closes any connection that sends no complete line within 30 seconds, so this one is closed. She reorders the script to connect once its data is ready.